**Q: I set up the Monday follow-up sweep in my own Claude Tag channel. I assumed each item shows up once and then I'd have to re-add it. Is that right?**

No re-adding is needed. If you scheduled the sweep in your Slack channel with the instruction "Keep listing each item until I mark it with a ✅," the Monday post names every commitment in that channel that is still unfinished, week after week. When you complete one, react with ✅ and it leaves the list. Anything without that reaction returns the following Monday. The list is drawn from that channel, so commitments made elsewhere in Slack should be forwarded there or described in a short note.